Being copied to linked organizations and belonging to a member's account are separate properties in the Compliance API Activity Feed. An SSO sign-in, successful or failed, has the first property only (`sso_login_succeeded`, `sso_login_failed`). Email-link sign-ins, social sign-ins, and sign-outs have both, and as account activities they are recorded only when the parent organization has verified the member's email domain. Their types are `magic_link_login_succeeded`, `social_login_succeeded`, and `user_logged_out`.